An app's operator service account is the identity that its back end authenticates as in Linked billing, the beta Claude Platform OAuth feature that bills a product's Claude usage to customers' own Claude organizations. For one group of customers, no other identity can bill: those who approved nothing except the deprecated scope `org:billing_attribution`. These customers have no token of their own, and the `access_token` from their code exchange isn't a substitute. Every request billed to them has to be made as the operator service account.